**Refreshing one record by its ID**

A school district's tool rechecks saved Claude conversations one at a time. It looks for a `data` array in the reply and logs every miss as "never existed."

Both assumptions are wrong for the Compliance API's single local session endpoint (Claude Enterprise only):

```bash
curl --fail-with-body -sS \
  "https://api.anthropic.com/v1/compliance/apps/sessions/local/clls_01HxKpLmNoPqRsTuVwXyZaBc" \
  -H "x-api-key: $ANTHROPIC_COMPLIANCE_ACCESS_KEY" \
  -H "anthropic-version: 2026-10-21"
```

Success returns the bare session object, with no envelope and no transcript content. A malformed ID returns 400. A 404 covers four cases that the response does not distinguish: the session does not exist, it is outside the organizations that the key can read (including under another parent organization), zero data retention is in effect for it, or all of its calls have aged past retention. "Not retrievable" is the accurate log entry.